Someone who wants to build a Tray workflow, run it, and then validate it using natural language can find a plugin for that purpose in the Claude marketplace. The listing limits its scope to Tray workspaces in the US region. That plugin is named Tray iPaaS, and its page is claude.com/marketplace/plugins/tray-ipaas.